**`inferenceVertexWorkforceOidc`**

`inferenceVertexWorkforceOidc` is an object key, available since Claude Desktop 1.10628.0, that describes your organization's OpenID Connect identity provider (IdP) for Claude Desktop on 3P with Google Cloud's Agent Platform (formerly Vertex AI). Users sign in at that IdP, and the app exchanges their ID token at GCP STS. Of its nine attributes, only `clientId` is marked required: the OAuth client ID of the desktop app registration at the IdP (public client, PKCE). The `scopes` attribute is a space-separated string whose default is `openid profile email offline_access`.